**Responding to "command contains the invisible character"**

The Claude Code error `command contains the invisible character` means that the PowerShell tool refused a command holding U+FEFF (byte order mark) or U+180E (Mongolian vowel separator). What you do depends on where the command came from. For a command that Claude wrote, you have nothing to fix, because the message tells Claude how to rewrite it. For a skill or command file, the message comes after `No shell command in <name> was run`, and you need to find the character in that file and remove it.